Updating existing rows and inserting new ones in a single Databricks SQL statement needs a match condition and two outcomes. Rows that satisfy `target.id = source.id` go to `UPDATE SET *`, and incoming rows with no match go to `INSERT *`. The full statement is `MERGE INTO target USING source ON target.id = source.id WHEN MATCHED THEN UPDATE SET * WHEN NOT MATCHED THEN INSERT *`. It is listed as "Merge (upsert)" among the Delta Lake features in `sql-queries`, a skill in the data plugin of Anthropic's knowledge-work-plugins GitHub repository.